The Aikido Security plugin for Claude Code does not stop at reporting a vulnerability. When a scan finds one, the plugin applies remediation guidance and then scans again. It repeats this fix-and-rescan cycle up to three times, with the aim of reaching code that comes back clean.